**`TELEGRAM_STATE_DIR` and the Telegram plugin's state directory**

`TELEGRAM_STATE_DIR` is the variable with top priority when the Telegram plugin for Claude Code, from Anthropic's claude-plugins-official repository, locates its state directory. If it is set, its value is the directory. Otherwise the path is `channels/telegram` under `CLAUDE_CONFIG_DIR`, and failing that under `$HOME/.claude`, which yields the default `~/.claude/channels/telegram`. The `/telegram:configure` skill resolves the path first, with this command:

```bash
echo "${TELEGRAM_STATE_DIR:-${CLAUDE_CONFIG_DIR:-$HOME/.claude}/channels/telegram}"
```